**Q: Duplicate found. Then what?**

The ticket-triage skill in Anthropic's customer-support plugin lists four actions for a ticket that duplicates an existing one. Link the new ticket to the existing ticket. Notify the customer that this is a known issue being tracked. Add any new information from the new report to the existing ticket. Finally, bump the priority if the new report adds urgency, for example because it shows that more customers are affected.

The priority bump is conditional: it depends on the duplicate report adding urgency, while the linking and the customer notification apply whenever a duplicate turns up.